**How do I get the run history for a Managed Agents deployment in Python, and can I see just the failures?**

Use `client.beta.deployment_runs.list`. In Claude Managed Agents (beta), a deployment run records one trigger attempt by a scheduled deployment. This loop prints the session ID for successes and the error type for failures:

```python
for run in client.beta.deployment_runs.list(
    deployment_id=deployment.id,
):
    print(run.created_at, run.session_id or run.error.type)
```

Adding `has_error=True` narrows the list to runs with errors, where `run.error.type` and `run.error.message` tell you why session creation was rejected:

```python
for run in client.beta.deployment_runs.list(
    deployment_id=deployment.id,
    has_error=True,
):
    print(run.created_at, run.error.type, run.error.message)
```

The filter saves you from sorting successes out in your own code.